**Routing results between agents at no token cost**

Sending only the "confirmed" verdicts on to skeptic agents needs no model call in a Claude Code dynamic workflow. The orchestration script that Claude writes is JavaScript, so the selection between phases is ordinary code and uses zero tokens. The verdicts it selects from arrive as structured output, because each verifier subagent is forced to return them in that form. What forces it is the `schema` option, a JSON schema set in the options of `agent(prompt, options)` next to a label, a phase or a model.